**How often are sessions reviewed, and can I trigger it by hand?**

*Self-hosted Claude Managed Agents, risk detection on. Schedule? Manual trigger?*

The review happens daily. With risk detection turned on, your server runs a check every day in which Claude reviews the agents' sessions for risky behavior. The check covers sessions that are new or that have changed.

A manual trigger exists too. Open the console on your server and click **Run check** to check now instead of waiting for the daily run. That is handy after you turn the feature on and want to see your first findings. Keep in mind that checks are billed to your organization and that they skip very large sessions.